**How agent view uses limited terminal height**

Active Claude Code background sessions get screen space first in agent view (`claude agents`, a research preview). If the terminal has few lines, the header shrinks to one summary line, which keeps working sessions and those awaiting input in sight. Whatever height remains below the live groups goes to `Completed`, and any completed sessions that overflow it are tucked into a single row reading `… N more`.